# Worked example: the React `ScreenShare` component for the Zoom Video SDK for Web

The screen-share guide in the partner-built Zoom plugin includes a React component, `ScreenShare`, that takes `client` and `stream` as props and handles both sending and viewing.

**Sending.** To start, the component creates a canvas in code and passes it to `startShareScreen`. Stopping calls `stopShareScreen`. Both update the `isSharing` state, which selects the button that is shown.

```typescript
const startShare = async () => {
  try {
    const canvas = document.createElement('canvas');
    await stream.startShareScreen(canvas);
    setIsSharing(true);
  } catch (error) {
    console.error('Share failed:', error);
  }
};

const stopShare = async () => {
  await stream.stopShareScreen();
  setIsSharing(false);
};
```

**Subscribing.** Inside `useEffect`, two listeners are registered, and the cleanup function removes both.

```typescript
client.on('active-share-change', handleShareChange);
client.on('passively-stop-share', handlePassiveStop);

return () => {
  client.off('active-share-change', handleShareChange);
  client.off('passively-stop-share', handlePassiveStop);
};
```

`handlePassiveStop` consists of the single call `setIsSharing(false)`, so a forced stop resets the sharing state.

**Viewing.** `handleShareChange` responds to `active-share-change`, the event that fires when someone starts or stops sharing, with payload `{ state: 'Active' | 'Inactive', userId }`. When the state is `'Active'`, the handler stores the user ID, calls `stream.attachShareView(payload.userId)` and appends the returned element to the container held in `containerRef`. For any other state it calls `stream.detachShareView(activeShareUserId)` if an ID is stored, resets that ID to `null` and clears the container.

The SDK also has `peer-share-state-change`, which fires when a peer's share state changes and carries `{ action: 'Start' | 'Stop', userId }`. This component does not subscribe to it.